The consequential-action gate in the internal-investigation skill of Anthropic's employment-legal plugin (claude-for-legal repository) applies before content is produced for an external response. That means an EEOC, DFEH or state agency charge response, a reply to a plaintiff's-counsel demand letter, a regulator response, or any formal complaint reply. The skill tells Claude to read `## Who's using this` in `~/.claude/plugins/config/claude-for-legal/employment-legal/CLAUDE.md`. If the role is Non-lawyer, Claude is told to ask whether an attorney has reviewed the response and not to produce the draft without an explicit yes.